When an organization is HIPAA-enabled, its developers can't show streamed status lines about what Claude is working on, because thinking titles, the beta Claude Messages API feature that supplies them, lack eligibility for HIPAA readiness. The error is tied to the header: a 400 comes back on any request that includes `thinking-display-titles-2026-12-01`. Such an organization should leave that header out of its requests and choose a `thinking.display` value other than `"titles"`.